Oluwaseun supervises returns at an online furniture shop. He wants Claude to look after the returns channel on an ongoing basis, but the procedure exists mostly in his head, and he'd like to try the arrangement before making it official.

In Claude Tag, an ongoing job like this is a standing responsibility, and the hand-off has two stages. First, he documents the standard process and gives it to Claude in the channel with automatic replies on, so that Claude can respond without an @-mention. Claude saves the job to the channel's notes and gets sharper as it runs.

The second stage comes once the job works the way he wants. Oluwaseun then opens the Configure link and adds the job to the channel's instructions. That step matters because instructions outrank memory.